`claude_proj_file_...` IDs are among the project file IDs that the Claude Compliance API's file endpoints, `/v1/compliance/apps/chats/files/*`, accept in the path. The same endpoints take the IDs listed in the `files` array, along with the `claude_file_...` IDs found in a chat message's `generated_files` array. A `claude_gen_file_...` ID from that second array is rejected there.